# Case study: release procedures for a multiagent session

An engineering group runs a session in Claude Managed Agents (beta) in which several agents prepare software releases together. The agents are general-purpose, and the group wants them to follow its own review and release procedures.

**The fit.** Skills address this need. They are reusable, filesystem-based resources that hold workflows, context and best practices for a domain, turning a general agent into a specialist. Every skill works in the same manner: the agent uses it automatically when it is relevant to the task.

**The routes considered.** One route is to attach skills through each agent's `skills` array. The other is to load them from a GitHub repository mounted on the session, where they are discovered at `.claude/skills/<skill-name>/SKILL.md` when the session starts. Repository discovery runs in cloud sandboxes, since self-hosted sandboxes don't support GitHub repository resources. Repository skills are agent instructions loaded with no review step, so anyone able to commit can add or change one. Only trusted repositories should be mounted. Had the group been on Amazon Bedrock, its agents would have received skills from folders instead, with neither the Skills API nor GitHub involved.

**The choice.** The group's repository accepts outside contributions, so it uploaded custom skills to its workspace and attached them through the `skills` array.

**The limit check.** A session supports at most 500 skills, and the count is the deduplicated set across all of the session's agents. The group's code-review skill is attached to three agents but counts once. With one further skill unique to each of those agents, the session's total comes to four.